`SetExtraFields` accepts a `map[string]any` and adds its entries to the body of an Anthropic Go SDK request, even when they don't conform to the struct. If a key in the map matches a struct field, the extra value overwrites that field. In the illustrative example, the API specifies an int for `x` and the request carries a float. For security reasons, pass only trusted data to this method.

```go
p.SetExtraFields(map[string]any{
	"x": 0.01, // send "x" as a float instead of int
})
```